`now.config.json` is the file that marks a project as a fluent application, according to the now-sdk skill in the ServiceNow SDK plugin for Claude. The skill's description gives a location as well as a name: the file sits at the project root. This marker matters because the skill is meant to be used when a user prompts for edits within a fluent application.

```
now.config.json
```